**Q: If sandbox code used an access token from our own organization, wouldn't the agent's budget and approvals cover its calls? That seems like a clean swap for the contractor's key it uses now.**

They wouldn't, and that swap is one to avoid. In Claude Managed Agents (beta), when code in a `limited` sandbox calls the Claude API with an API key or access token from the session's organization (the one that runs the session), the agent's tool settings, approvals and budget do not apply to those calls. An access token is no better than an API key in this respect.

Move the call out of the sandbox instead. A result that the agent needs mid-session can come from a narrow custom tool that your application runs and whose input it checks.